**Workato's observations on Claude and structured outputs**

Workato's team reported two observations in Anthropic's case study about the company. The team saw that Claude could both generate and interpret structured outputs such as diagrams, mockups and summaries. It also noted that large projects can cause other models to time out or lag. These are Workato's own observations, and they were given without naming a Claude version or identifying the other models.